Must a locksmith dispatch service move to a newer model generation before its agent can use uploaded job-pricing procedures? Its developer tuned the prompts on `claude-haiku-4-5-20251001` for quick jobs and `claude-opus-4-7` for commercial bids, and he would prefer to leave them alone.

No move is required. The procedures would be attached as skills, reusable packages of domain expertise in Claude Managed Agents (beta, header `managed-agents-2026-04-01`), and both of his models are supported. The supported Claude 4-generation models are `claude-opus-4-8`, `claude-opus-4-7`, `claude-opus-4-6`, `claude-sonnet-4-6`, `claude-opus-4-5-20251101` and `claude-haiku-4-5-20251001`.

Two of those IDs, the Opus 4.5 and Haiku 4.5 ones, are listed with a date suffix, while the other four have none. In Python, he creates each agent with `client.beta.agents.create`, keeps the `model` value he already uses, and lists the pricing skill in `skills`.